Kofi runs release coordination for a mobile app. His script should tag a colleague by name in a Jira Cloud comment, and it should also print ticket descriptions so he can read them, but what comes back is nested JSON.

Both needs involve Atlassian Document Format (ADF), the JSON tree Jira uses for descriptions and comment bodies. According to the jira-api skill in Anthropic's claude-tag-plugins repository, a user is mentioned with a `mention` node that carries their `accountId`, the identifier Jira Cloud uses for users:

```json
{"type":"mention","attrs":{"id":"<accountId>"}}
```

For legible output he has two routes. He can request `expand=renderedFields` to get HTML:

```
GET /rest/api/3/issue/PROJ-99?expand=renderedFields
```

Or he can walk the ADF tree himself and concatenate the `text` nodes.